`tool_result_content` is the function in the Python "Build an MCP client" tutorial (MCP Python SDK 2.4.0 or higher) that turns a Model Context Protocol tool result into content for Anthropic's Messages API. It produces a text block from two MCP types. A `TextContent` block contributes its `text`. An `EmbeddedResource` contributes `resource.text`, provided that its `resource` is a `TextResourceContents`.

```python
if isinstance(block, TextContent):
    content.append({"type": "text", "text": block.text})
elif isinstance(block, EmbeddedResource) and isinstance(block.resource, TextResourceContents):
    content.append({"type": "text", "text": block.resource.text})
```

All three types are imported from `mcp_types`.